To read the rate limits of one Anthropic workspace from a Terraform configuration, you need only that workspace's ID. Pass it as the String argument `workspace_id`, and the entries are returned in a read-only list named `items`. The data source that does this is `anthropic_workspace_rate_limits`. It belongs to the `anthropics/anthropic` provider, which is public beta software, so breaking changes may require updates to a configuration.

```hcl
data "anthropic_workspace_rate_limits" "limits" {
  workspace_id = "<workspace ID>"
}
```